**Lead wants a punch list for our Claude Mythos 5.1 → 5.2 upgrade. What goes on it besides tool changes?**

Start with the model ID in your Messages API requests:

```python
model = "claude-mythos-5-1"  # Before
model = "claude-mythos-5-2"  # After
```

Claude Mythos 5.2 is limited to organizations verified through Anthropic's verification programs, so confirm access before switching. Then add these items:

- Handle `stop_reason: "refusal"`, and read `stop_details.category` before your code touches the response content.
- Repeat your effort sweep (testing the `effort` levels, which control how deeply the model thinks).
- Measure cost and latency again to set new baselines.
- Review the system prompts, skills, and other instructions you carry over, since they were designed for earlier models.